Allow "Always allow" for connector tools is an organization setting that governs Cowork. For Claude's Microsoft 365 connector, it decides whether Cowork users can choose Always allow on the tools that require confirmation: sending or forwarding email, sending Teams messages, creating, changing, deleting or responding to calendar events, and setting an automatic reply. Users can make that choice in Cowork only when the setting is on. Always allow lets Claude use a tool without asking first.